**Conversation history in a Claude API tool loop**

The conversation history is the set of messages that a multi-turn tool-use loop accumulates, including Claude's responses and the tool results returned to it. It maintains the complete context of the exchange. Because earlier results remain in that history, Claude can build on them in later turns and can use multiple tools across several turns of Claude API calls to fully answer a complex user request.